Two engineers at a music-streaming service each finished preparing a cluster, and each still has a private key file in a working folder. The first generated the key today. The second borrowed a copy of it for another cluster behind the same link from claude.ai to the playlist server.

Their cleanup differs under the **Your own CA** option of an MCP tunnel in Claude Enterprise. In that option, the certificate authority (CA) files `ca.crt` and `ca.key` go into a Kubernetes Secret named `tunnel-ca` for the Helm install. After that Secret is created, the engineer who created the CA moves `ca.key` out of the directory where it was made and into the team's secrets manager. The engineer who reused an existing CA deletes the working copy of `ca.key`. The key also remains in `tunnel-ca`, readable by anyone who can read the namespace's Secrets.